**Why Claude knows a call was blocked but not where a backup went**

In Claude Code, Claude can learn why a tool call was denied, yet have no idea which file holds a chat-history backup made just before compaction. The first is possible because the standard error of a blocking handler is saved into context. The second happens because most handler output stays out of the main window unless the configuration explicitly returns it, as with a backup on the `PreCompact` event. Both cases describe hooks, Claude Code's lifecycle-event handlers, in Anthropic's "Steering Claude Code" article of June 18, 2026.